Remove `inference.attribution`, or its counterpart `CMA_INFERENCE__ATTRIBUTION`, from your settings when you upgrade self-hosted Claude Managed Agents from 0.15.0 or earlier. A server on a later release, such as 0.20.0, doesn't start while either one is present. In releases after 0.15.0, each model call that goes to the Claude API includes the session ID, the agent ID, and the environment ID.